**Compaction `instructions` and other settings are use-case specific**

The compaction `instructions` string in the Claude API customizes the summarizer prompt used when compaction condenses a long conversation. It does not transfer between use cases. A coding agent and a research agent might both use compaction, but the string that works for one won't work for the other. The same is true of the thresholds for tool-result clearing, which drops old tool output, and of what you guide the model to write to `/memories` with the memory tool. Each use case needs its own experimentation.